Having finished the practice exercises with a fake client, a criminal defense clinic student asks what comes next and how a real case will differ. The `/ramp` onboarding walkthrough, in the legal-clinic plugin of Anthropic's claude-for-legal repository, addresses this in its closing. It recaps that the student has run an intake, drafted a document and built a research roadmap. It then says: "Your first real case will feel similar, except the client is real and the professor is reading your work." The last line points the student to the one-page reference card, which is generated with:

```
/ramp --card
```